Keeping every script inside the repository is house style for a team building a Claude-powered parking-fine appeal drafter, so they ask why the eval report script has to stay outside it.

The Claude API skill runs its report builders, `build-report.mjs` and `build-report-lite.mjs`, only from the extracted skill directory, and the reason is how they execute. A builder runs unattended every round under the user's standing approval, so the file being run must not change silently.

The skill directory sits outside the project. A write there still goes through a permission prompt, whereas a write to the current working directory could land silently. The team therefore leaves the builder in the skill's `shared/evals/report/` folder, never copies it into the project, and points it at `.claude/hillclimb/<flow>/`.